**Questions and answers: Claude use-case guides and who runs the agent loop**

**Which use cases have a production guide from Anthropic?**
The Claude Platform documentation has five in-depth guides to common use cases. They cover commerce agents, legal summarization, content moderation, customer support agents, and ticket routing.

**My team spends a long time reading legal documents. Is there a guide for that?**
Yes. Anthropic's legal summarization guide is about having Claude summarize legal documents, pulling out the key information so that research goes faster.

**Does the commerce agent guide cover only agents for shoppers?**
No. It covers merchant agents as well as shopping agents, and both are built from an open-source blueprint.

**Does that blueprint tie me to one way of building with Claude?**
It does not. The blueprint runs on all three build paths: the Messages API, the Claude Agent SDK, and Claude Managed Agents.

**I don't want to write an agent loop. Which paths let me skip it?**
The agent loop is the code that drives an agent's work, and two paths supply it for you: the Claude Agent SDK and Claude Managed Agents.

**How do those two differ, if both supply the loop?**
They differ in where the loop runs. The Claude Agent SDK gives you the loop and tool execution inside a process that you operate, which places it between the Messages API and Managed Agents in control versus offloading. With Claude Managed Agents, Anthropic hosts the loop, along with tool execution and the runtime.